How an organization adopts AI, and how it pictures the changing role of its engineers, depends in part on whether it sees AI coding as handed off entirely or as shared work. Humans still review the code even when the more routine tasks go to AI, which makes the arrangement highly collaborative and not "fully delegated." Anthropic makes this argument, and stresses that the distinction matters, in its 2026 Agentic Coding Trends Report.